Mei, a backend developer, has her sandbox filter add a header to approved requests, yet calls to an unencrypted test server come back with 403. In Anthropic's Sandbox Runtime (srt), this is the default behaviour of `network.allowPlaintextHeaderSet`, the option that lets an allow decision from `filterRequest` set headers on plain-HTTP requests.

It is off by default because a header set there would travel in cleartext. While it is off, an allow decision carrying `setHeaders` is refused with 403, and nothing is forwarded, for every request the proxy receives in cleartext, including one with an absolute `https://` URI. An allow without `setHeaders` is unaffected, and header removals always apply.

Mei has two routes. She can turn the option on before the proxy starts, or her callback can check its second argument, which reports `scheme: 'http'` for these requests, and leave `setHeaders` out.